**Continue as new project** is an item in the **Continue in project** submenu of a Claude Code session you started yourself. It creates a new project from that session; Projects, in public beta, let Claude coordinate related tasks in one conversation. The project opens, Claude reads the session, and it posts **Setup recommendations** in the project conversation for you to confirm. The original session stays in your session list, and if it was mid-turn it keeps running, so stop it yourself if you don't want both working at once. Team and Enterprise plans don't show **Continue in project**.